**Web domain restrictions in two APIs**

Claude Platform lets a developer control which sites Claude's `web_search` and `web_fetch` tools can reach. The control consists of two fields. `allowed_domains` names the only hosts a tool may reach, and `blocked_domains` names hosts it may never reach. Two APIs offer these web domain restrictions, at different levels of maturity: the feature's status is Available in the Messages API and Beta in Managed Agents.

The field names are identical in both APIs, but their location differs. A Messages API caller puts `allowed_domains` or `blocked_domains` on the `web_search` or `web_fetch` tool inside the request itself. A Managed Agents developer puts the same fields on the `web_search` and `web_fetch` entries of the agent toolset, the set of built-in tools configured for an agent.

Beta status has a practical consequence for Managed Agents. Requests need the beta header `managed-agents-2026-04-01`. No other beta header is required for domain restrictions, and this one belongs to Managed Agents alone, so a Messages API request that filters domains needs no beta header for that purpose. Beta headers in general are how Claude Platform opens experimental features and new model capabilities to developers before those become part of the standard API.

| | Messages API | Managed Agents |
| --- | --- | --- |
| Status | Available | Beta |
| Where the lists go | On the tool in the request | On the agent toolset entries |
| Required beta header | None for this feature | `managed-agents-2026-04-01` |